A developer looking for the signing credentials of a Zoom Meeting SDK app on Android opens Zoom Marketplace, selects the Meeting SDK app and goes to App Credentials. Two required values are there, according to the Android Meeting SDK reference in the Zoom plugin for Claude (anthropics/knowledge-work-plugins). One identifies the SDK for signing and belongs in `ZOOM_SDK_KEY`. The other is the secret used for signing on the server side, and it belongs in `ZOOM_SDK_SECRET`.